**Q: Got the `code` back from Zoom's redirect. Now what?**

Exchange it for tokens. In Zoom's authorization code flow, as the Zoom plugin's zoom-oauth skill describes it, the app posts the code and the redirect URI to the token endpoint with the `authorization_code` grant type. A Basic header carries the Base64-encoded client ID and secret:

```bash
POST https://zoom.us/oauth/token?grant_type=authorization_code&code={CODE}&redirect_uri={REDIRECT_URI}

Headers:
Authorization: Basic {Base64(ClientID:ClientSecret)}
```

If the app uses PKCE (Proof Key for Code Exchange), add a `code_verifier` parameter to this request. The response contains two tokens: an `access_token` with `expires_in` set to 3600 seconds, and a `refresh_token` for getting later access tokens.